Early access is how dreams are delivered today: these Claude Managed Agents jobs, which reorganize a memory store using past session transcripts, are in research preview. Two values are listed as required for them, `dreaming-2026-04-21` and `managed-agents-2026-04-01`. Both belong to the Claude API mechanism for reaching experimental features and new model capabilities ahead of their arrival in the standard API, known as beta headers.